**Has any workspace ever used this bucket?**

That question matters when you review Amazon S3 resources set up as customer-owned storage for Enterprise Frontier Safeguards (EFS), which is in beta. If the answer is yes, even for a single Claude workspace, regard three items as bound to the organization that owns the workspace. They are the IAM roles, the KMS key, and the name of the bucket.